**Catching vulnerabilities while Claude writes code**

A Claude Code user who wants security flaws found at the moment code is being written can look in the claude.com plugin marketplace. One plugin there is described as spotting vulnerabilities in real time and also steering Claude toward secure code from the outset. That plugin is named Semgrep, and its one-line summary reads: "Semgrep catches security vulnerabilities in real-time and guides Claude to write secure code from the start."